# Questions and answers: sessions or sandboxes won't start after a self-hosted Claude Managed Agents upgrade

These answers cover self-hosted Claude Managed Agents deployments upgraded to 0.20.0. Two causes lie in agent definitions and two in Kubernetes sandbox setup.

**Why can one particular agent no longer start sessions?**
Look at its custom tools. In releases after 0.17.0, a custom tool's name can't begin with `ant__`, and any agent carrying one is blocked from starting sessions. Create a new agent version with a different tool name and direct coordinators and clients to it. Clients should recognize the old and new names until existing sessions end.

**My coordinator says `latest` for a skill, and its subagent names the newest version number. Is that a match?**
No. After 0.17.0, a coordinator and its subagents must write a shared skill's version identically, and `latest` counts as different from the newest number. Sessions don't start until you pick one value. After updating the subagents, point the coordinator to the updated ones.

**Why do sandboxes fail when `egress.mode` is `closed` or `gateway`?**
For Kubernetes upgrades from 0.16.0 or earlier, a sandbox doesn't start if it can reach the internet over IPv6, or if it can reach node-level DNS such as NodeLocal DNSCache. Run the startup checks yourself and close any route they find open.

**Our images are preloaded on the nodes. What changed?**
Kubernetes deployments with preloaded images that come from 0.16.0 or earlier need this in every sandbox values file, such as `cma-values.yaml`:

```yaml
image:
  pullPolicy: IfNotPresent
```

Without it, sandboxes don't start.